A developer building a morning news digest enables `web_search` on the Claude API and writes a handler that waits to be asked to perform each search. The handler never fires, yet the answer already cites fresh stories.

This is the expected behavior. `web_search` is a server tool, meaning Anthropic runs its code. When a turn calls only server tools, a server-side loop normally runs the operation and feeds the output back to the model before the response reaches the application. The response contains `server_tool_use` blocks showing what ran and what came back.

In this common case, his job is to enable the tool and read the final answer, so the search handler can go. The loop can still stop before it completes, most often because it pauses with `stop_reason: "pause_turn"`, and his code should check for that.